**`ANTHROPIC_BEDROCK_BASE_URL`**

`ANTHROPIC_BEDROCK_BASE_URL` is the environment variable that overrides the Amazon Bedrock API endpoint URL in the Claude Code Base Action, the GitHub Action that runs Claude Code in workflows. Without the override, the URL is constructed automatically from the `AWS_REGION` environment variable. The README's example of a constructed endpoint is `https://bedrock-runtime.us-west-2.amazonaws.com`, which contains the region `us-west-2`.